**`user_profile_id` revocation and the per-request connection limit**

`user_profile_id`, given as a `uprof_` ID to the Claude Platform OAuth (beta) revocation endpoint, ends all of your app's connections on one user profile. When the profile has too many connections for a single request, the endpoint returns `invalid_request`. Don't assume that nothing changed, since the refused request might have ended some of the connections. End the rest individually by sending each `connection_id`, which is an `ocon_` ID.